Does `packagist.org` or `repo1.maven.org` need its own `allowed_hosts` entry in a Claude Managed Agents (beta) sandbox on `limited` networking? Not when one flag is on. Those PHP and Java hosts share an Anthropic-maintained, changeable list with `archive.ubuntu.com` (apt), `rubygems.org` (Ruby), `crates.io` (Rust), `nodejs.org`, `registry.yarnpkg.com` and `registry.npmjs.org` (Node.js), and `files.pythonhosted.org` and `pypi.org` (Python). The list also holds `ghcr.io`, `registry-1.docker.io`, `bitbucket.org`, `gitlab.com` and `github.com`. Traffic is not one-way, since uploads to these hosts go through too. The flag is `allow_package_managers`, set to `true`.